During review of a pipeline-built test set for a Claude API application, a developer might spot two cases whose expected answers are cut off mid-sentence and correct them directly. Any other case truncated by the same upstream fault stays broken, because the visible defects were only symptoms. The lasting repair is to change the pipeline and produce the cases again. Claude Platform's eval health checklist states this rule for generated cases as "fix the generator, not the filter."